**Briefing memo: Claude Managed Agents at a glance**

*For:* an engineering lead who needs the basics on one page.

*The working model.* A developer defines an agent, a reusable configuration that holds the model, system prompt, tools, MCP servers and skills. That definition is written once. Each new session then points to the agent by its ID, so application code does not rebuild the configuration for each run. Agents carry versions, which helps when one configuration serves many sessions.

*Maturity and availability.* The feature is in beta, under the header `managed-agents-2026-04-01`, everywhere it is offered: the Claude API, Amazon Bedrock, Claude Platform on AWS, and Claude Models on Google Cloud (Anthropic managed). On Amazon Bedrock, parts of agent setup work differently.

*Data retention.* A session is a stateful resource, and its transcript remains stored until someone deletes it. Claude Managed Agents is not eligible for ZDR (zero data retention). The one exception is self-hosted Managed Agents under Legacy ZDR.

*Model coverage.* Twenty model IDs across five families are supported.

| Family | Model IDs |
| --- | --- |
| Fable | `claude-fable-5-2`, `claude-fable-5-1`, `claude-fable-5` |
| Mythos | `claude-mythos-5-2`, `claude-mythos-5-1`, `claude-mythos-5`, `claude-mythos-preview` |
| Opus | `claude-opus-5-6`, `claude-opus-5-5`, `claude-opus-5`, `claude-opus-4-8`, `claude-opus-4-7`, `claude-opus-4-6`, `claude-opus-4-5-20251101` |
| Sonnet | `claude-sonnet-5-6`, `claude-sonnet-5-5`, `claude-sonnet-5`, `claude-sonnet-4-6` |
| Haiku | `claude-haiku-5-5`, `claude-haiku-4-5-20251001` |

Two of the IDs, `claude-opus-4-5-20251101` and `claude-haiku-4-5-20251001`, end in a date-style suffix that is part of the identifier.